**Q: When a swap has several inflows, doesn't the TRES ASC 845 skill weight the adjustment by each inflow's dollar value?**

It weights by token amount instead. For a swap with many inflows and one or many outflows, the tres-asc845-swap-reprice-skill in the TRES Finance plugin for Claude Code computes:

```
difference = totalOutflowFiat - totalInflowFiat
totalInflowTokens = sum(inflow.amount for each inflow)
for each inflow:
    tokenProportion = inflow.amount / totalInflowTokens
    inflow.newFiatValue = inflow.fiatValue + (difference * tokenProportion)
```

Take an outflow of 100 tokens worth $100 and inflows of 25 tokens at $25, 25 at $25 and 35 at $35. The inflows total $85 and 85 tokens, so the difference is $15. The first two inflows each gain $4.41 and become $29.41, and the third gains $6.18 and becomes $41.18, for a total of $100.00.